With approval for a trial in hand, a software architect had to choose which old system to start with and what to do in the first days. The example timeline in Anthropic's Code Modernization Playbook devotes weeks 1-2 to this. The target is a low-risk, high-visibility legacy system, for instance a batch reporting module, a standalone calculation engine or a peripheral integration service. It should be complex enough to showcase AI capabilities yet isolated enough that problems won't impact core operations, so it can demonstrate value while building organizational confidence. During the same two weeks the team carries out what the playbook calls "code archaeology": analyzing program flows, mapping data dependencies and documenting the business rules embedded in legacy subroutines.